An organization returning to a Claude model it hasn't called lately still gets a starting amount of token usage per minute on the Claude API. From there, each minute allows up to one step above the recent per-minute peak, so successful traffic pushes the allowance upward until it reaches the rate limit. A stretch of lower usage brings it down again, though never under the starting amount. This moving allowance, recent peak plus a step, is the ramp limit.